Dozens of independent bookshops use a shelf-talker writing tool, and several have asked to pay for their Claude usage from their own Anthropic accounts. The tool's developer needs something on the Claude side that means "this shop," so each link has a place to attach.

Claude Platform OAuth uses a user profile for this. A user profile is a record that stands for one of your customers, and it lives in your own Claude organization, not in the shop's. When a shop links, the resulting customer's connection ties the shop's Claude organization to that user profile.

User profiles are served by the Claude API at `https://api.anthropic.com`. If a request passes a `user_profile_id` that isn't an active user profile in your organization, the PAR and token endpoints return `invalid_request`. Claude Platform OAuth is in beta, so parameters and behavior can change.